**Why a 1920×1080 screenshot becomes 1456×819 for Claude**

A developer who knows that standard-tier Claude models allow 1,568 px per side might expect a 1920×1080 screenshot to shrink to 1568×882. The actual result on the Claude API is 1456×819, and coordinates converted with the wrong size all miss visibly. At 1568×882 the image would cost 56 × 32 = 1,792 tokens, above the tier's budget of 1,568. Side length is the deciding factor only for stretched shapes such as panoramas and tall phone screenshots. For almost every other photo or screenshot, the binding constraint is the visual token limit.